Headless mode, run with `claude -p`, is what the claude-automation-recommender skill recommends for CI and automated pipelines. The skill, from the claude-code-setup plugin in anthropics/claude-plugins-official, shows two examples. The first is a pre-commit hook that allows the Edit and Write tools, and the second is a CI pipeline with structured output piped into another command:

```bash
# Pre-commit hook example
claude -p "fix lint errors in src/" --allowedTools Edit,Write

# CI pipeline with structured output
claude -p "<prompt>" --output-format stream-json | your_command
```